**`i/o timeout`, `connection refused`, and `lookup` mail errors**

These three fragments can appear in mail-related messages in the log of a self-hosted Claude Managed Agents server, and in the output of the `check-mail` command. All of them share one fix. Check the values of `mail.host` and `mail.port`, and confirm that the Managed Agents server can reach that host and port directly. Restart the server after correcting the problem.